Most of a large catalog can wait to be discovered, but the handful of tools that a Claude API application calls most often should stay loaded. The recommended number to leave without `defer_loading: true` is 3–5. For everything that is deferred, a system prompt line naming the categories tells Claude what it can look for, such as "You can search for tools to interact with Slack, GitHub, and Jira." Both practices are optimizations for the tool search tool.